A key's actions menu on the API keys page at admin.claude.com lets a parent owner or admin disable, re-enable, or delete that key. This console belongs to Claude centralized management, in beta on Enterprise plans. Keys created in it show the parent organization's name in the Organization column. A key that was created from a child organization but works across every organization shows the child organization's name with a warning icon. Such keys keep working and are managed on the same page.